Notifying participants when a meeting is captured is part of what the Claude marketplace listing for one AI meeting notetaker calls a consent-first design. The same listing says that enterprise-grade privacy, security and compliance controls (SOC 2 Type II) govern how meeting data is handled. Both claims are made for Read AI, the meeting intelligence platform that brings notes and transcripts into Claude.